# Design note: one migration standard for services in many languages

**Context.** Our services call Claude through Amazon Bedrock, some on `bedrock-mantle` (Messages API) and some on `bedrock-runtime` (InvokeModel and Converse). All are moving to Claude Platform on AWS, where Anthropic operates the stack and AWS handles authentication and billing.

**Packages.** Each service adopts the package for its language:

| Language | Package |
| --- | --- |
| Python | `anthropic[aws]` |
| TypeScript | `@anthropic-ai/aws-sdk` |
| C# | `Anthropic.Aws` |
| Go | `github.com/anthropics/anthropic-sdk-go/v2/aws` |
| Java | `com.anthropic:anthropic-java-aws` |
| PHP | `anthropic-ai/sdk` |
| Ruby | `anthropic` |
| Rust | `anthropic --features aws` |

Python services drop `anthropic[bedrock]`. For PHP and Ruby the name is the one already used with Bedrock.

**Clients.** `AnthropicBedrockMantle` on `bedrock-mantle`, and `AnthropicBedrock` or the Bedrock SDK on `bedrock-runtime`, give way to the platform-specific client, named `AnthropicAWS` in Python. That client is in beta.

**Identity.** A single string, `aws-external-anthropic`, serves as both the SigV4 service name and the IAM action namespace. It supersedes `bedrock-mantle` and `bedrock`, and policies also need two STS actions. Services that authenticate with an Amazon Bedrock API key need a new Claude Platform on AWS API key, along with IAM permissions that allow its use.

**Organization.** Bedrock worked without any Anthropic organization. Signing up for Claude Platform on AWS creates a fresh one, and converting an existing Anthropic organization isn't possible, so the plan assumes the new one.

**Regions.** Availability covers all AWS commercial regions.